`fallback_credit` is a field of the `BetaUsage` object in the Claude beta Messages API. It gives the outcome of the `fallback_credit_token` that was presented on the request.

```
fallback_credit: BetaFallbackCreditUsage or null
```

Every response to a non-batch request that carried a `fallback_credit_token` includes it, in either redemption mode. In all other cases it is absent. Batch items are one such case: they accept the token, ignore it, and carry no outcome object.